**Q: Once the original bug stops showing up, the agent in Anthropic's re:Invent 2025 coding demo can just commit and move on, can't it?**

Not according to its Debugging Guide. The seventh and final step of the framework in `prompts/DEBUGGING_GUIDE.md`, in the archived `anthropics/riv2025-long-horizon-coding-agent-demo` repository, is "Verification After Fixes," and it opens with "Never assume a fix worked." Testing the specific issue is only one item in a six-part sequence, and the commit comes last:

1. Remove or comment out the debug logs.
2. Test the specific issue.
3. Test related functionality.
4. Check for side effects.
5. Run integration tests.
6. Commit the working solution.